Two network hops in an MCP tunnel stack are easy to mix up when planning addresses. One goes from cloudflared out to the tunnel edge and has its own egress range. The other runs from the tunnel proxy to your upstream MCP server. For MCP tunnels on Claude Platform, in research preview, this second hop, the proxy-to-upstream connection, supports IPv4 only, so give the proxy an upstream that it can reach at an IPv4 address.